**Q: A proposed rule we follow is open for public comment, and my team hasn't settled on whether to respond. Does Claude's Regulatory Legal plugin have anything for that?**

It does: the `comments` skill, which has this command:

```
/regulatory-legal:comments
```

The skill reviews open NPRM comment periods, logs decisions and tracks deadlines. NPRM stands for notice of proposed rulemaking, and the comment window is the period in which responses can be filed. The Regulatory Legal listing in the Claude marketplace says to use `comments` when an NPRM has a comment window open and you need to surface deadlines or decide whether to file, which matches your team's situation.